**Q: Does the dashboard-builder agent in the Allium plugin start from scratch? I figured it writes new SQL first and then makes the dashboard.**

A: Its description doesn't support that. In the Allium plugin for Claude, `dashboard-builder` creates or updates an Allium Explorer dashboard "from queries that already exist." Existing queries are the stated starting point. The agent is meant to be triggered whenever the user asks for a dashboard, a report page or a set of charts laid out together. Writing, debugging or optimizing SQL against Allium's blockchain data is what the plugin's listing assigns to another agent, `sql-expert`.